**Can't remove the token counter from our harness. What now?**

*The code running our Claude Fable 5 agent has to show the model its remaining context budget. How do I stop it from winding down because of that?*

Include a reassurance in the prompt. A visible remaining-token countdown is the most common trigger for a rare Claude Fable 5 behavior in very long sessions, where it trims its work, suggests a new session, or offers a summary and handoff. Hiding the count is preferred, but when it must be shown, wording like this helps:

```text
You have ample context remaining. Do not stop, summarize, or suggest a new session on account of context limits. Continue the work.
```